**`../skills/*` in an agent file**

`../skills/*` is a glob, a path containing a wildcard, and `ant apply` (`ant` CLI 1.30.0 or later) accepts it under a Claude API agent's `skills` field. Every skill it matches becomes a reference. Other matches, a README for instance, are skipped. Matching nothing at all is an error, for a glob and for a plain path alike.

```markdown
---
name: Code reviewer
model: claude-opus-5-6
skills:
  - ../skills/*
---

You review pull requests for correctness, security, and readability.
```